**Q: Isn't agent memory a black box? If the agent overwrites a note in Claude Managed Agents, I figure there's no way to tell what happened.**

There is a record. In Claude Managed Agents, a memory store is a set of files that sessions read and write under `/mnt/memory/`, and every write to it is recorded as an immutable version together with the session that made it. A file's changes can therefore be audited and traced to specific sessions.

In the Anthropic Python SDK, `client.beta.memory_stores.memory_versions.list(...)` reviews that history, and `client.beta.memory_stores.memories.update(...)` corrects a file that the agent got wrong. Memory stores are part of the Claude Managed Agents public beta, so the API may change before general availability.